**Q: A connect token ended up in a screenshot that left the company. Our tunnel is still on the research preview, so I figure the normal replace-and-revoke steps are good enough?**

They aren't the right procedure. For an MCP tunnel in Claude Enterprise, routine replacement is for a connect token that has not leaked: an Owner creates a new token, the old one stays active while each install of the tunnel stack switches over, and the revoke comes at the end. Once a token has leaked, follow the leaked-credential response instead. Being on the research preview doesn't exempt you, because the same rule applies to research preview tunnels. The connect token is the credential that your tunnel client reads at startup, so handle this one as a leaked credential and skip the routine steps.